For public reviews, the review-reputation skill in Anthropic's Small Business plugin prefers an export. It says that both Google Business Profile and Yelp let an owner download their reviews. An export carries each review's rating, date, reviewer name and full text, and it also contains reviews that the public page paginates away. The skill tells Claude to ask the owner for an export the first time it runs, noting that it takes the owner two minutes and improves every later run.